Late in a long customer-support thread, Lucía notices that the conversation summary in her logs is null. She starts writing a filter to strip such entries before the next request, worried that they will break it.

The filter is unnecessary. In the Claude API's beta Messages API (`POST /v1/messages`), that entry is a `compaction` block, a summary standing in for the messages it summarizes. A `compaction` block with null `content` can be sent back exactly as returned, and the server ignores it.

Whether null can occur depends on the `signature` field. A block that carries a `signature`, which belongs to the compact-2026-09-04 beta, never has null `content`. A block without a `signature` has null `content` when no summary was produced, as in Lucía's case:

```json
{"type": "compaction", "content": null, "encrypted_content": null}
```

Only her display code needs a null check, and only for unsigned blocks.